**Q: I have image.png on disk and I know Claude's image block needs something in its `data` field. How do I get from the file to that value in Python?**

The `data` field takes the file's contents as a base64 string, a text encoding of the binary bytes. Python's `base64` module produces it:

```python
import base64

with open("image.png", "rb") as f:
    image_bytes = base64.standard_b64encode(
        f.read()
    ).decode("utf-8")
```

The file is opened in binary mode with `"rb"`, `standard_b64encode` encodes the bytes, and `.decode("utf-8")` turns the result into a string. Place it in the block as `{"type": "image", "source": {"type": "base64", "media_type": "image/png", "data": image_bytes}}`. According to the Claude Academy course on Claude with Google Cloud's Vertex AI, each image can be at most 10MB, measured after this encoding.